**Worked example: muting a user with the Zoom Meeting SDK for Windows**

Suppose a C++ application that embeds a Zoom meeting needs to react to audio status changes and mute a participant. The Windows Meeting SDK skill in the partner-built Zoom plugin for Claude says the SDK has 35+ feature controllers, among them audio, video, chat, recording, participants, screen sharing, breakout rooms, webinars, Q&A, polling, whiteboard, captions and AI companion. It describes one three-step pattern that it says works for all features, and it demonstrates the pattern with audio.

**Step 1: get the controller.** Each controller is a singleton supplied by the meeting service.

```cpp
IMeetingAudioController* audioCtrl = meetingService->GetMeetingAudioController();
```

Chat is obtained the same way, with `IMeetingChatController* chatCtrl = meetingService->GetMeetingChatController();`.

**Step 2: implement the event listener.** This is the observer pattern: the listener is a class whose methods react to events. For audio it derives from `IMeetingAudioCtrlEvent`.

```cpp
class MyAudioListener : public IMeetingAudioCtrlEvent {
    void onUserAudioStatusChange(IList<IUserAudioStatus*>* lst) override {
        // React to audio events
    }
    // ... implement all required methods
};
```

**Step 3: register the listener and use the feature.**

```cpp
audioCtrl->SetEvent(new MyAudioListener());
audioCtrl->MuteAudio(userId, true);
```

The final comment in step 2 stands for work that still has to be done, since a listener needs all of its required methods. If the compiler reports an abstract class error, the skill's fix is to implement all virtual methods. A different family of build failure, errors about `uint32_t` or `AudioType`, is resolved by fixing the include order.